Henrik has taken over administration of a publishing house's Claude account from a colleague who changed teams. He is scripting his way through the account's configuration, and for each group of settings he wants to know how to read the current state and how to change it.

One of those groups is the organization's Compliance Settings. The Claude Platform Organization API exposes them at a single path, and the HTTP method decides what happens. Get Compliance Settings retrieves them:

```
GET /v1/organizations/compliance_settings
```

Update Compliance Settings changes them:

```
POST /v1/organizations/compliance_settings
```

Both operations apply to the organization, and neither path takes an ID. Henrik's script therefore uses `GET` to see what his predecessor left in place and switches to `POST` on the same path when he wants to update the Compliance Settings.